**Q: I'm on version 1.32.0 of the Anthropic Go SDK and can't find anything for Claude Managed Agents. Am I looking in the wrong place?**

Your version is one release too old. The Anthropic Go SDK (anthropic-sdk-go) added support for Claude Managed Agents in version 1.33.0, released on 2026-04-08, the day after 1.32.0 came out. Upgrade to 1.33.0 or later to get it.

If you also want the advisor tool, go one release further. Version 1.34.0, released on 2026-04-09, added the advisor tool as a beta feature. Any Go SDK version from 1.34.0 on is therefore past both releases: Managed Agents support from 1.33.0 and the beta advisor tool from 1.34.0.